Aiko builds a Model Context Protocol (MCP) server for a project-tracking app, where each signed-in person sees a different resource list. A shared gateway sits in front of it. She assumes she can stay silent about who may store responses and let the gateway guess.

MCP proposal SEP-2549 (Final, created 2026-04-09) makes the `cacheScope` field required, because there is no safe default for older servers. The server must explicitly declare the intended scope to prevent unintended caching of user-specific data.

```
{ resources: [...], ttlMs: 300000, cacheScope: "private" }
```

With `"private"`, only the requesting user's client MAY cache the result, and shared caches MUST NOT serve it to a different user. `"public"` suits lists identical for everyone. All pages of one paginated list request MUST share the same scope. `ttlMs` gives the freshness lifetime in milliseconds. The current MCP specification is authoritative for later changes.